A developer who wants to compose an HTML email template out of React components, render an email to HTML, or give an application a visual email editor based on the React Email visual editor has a dedicated skill for those tasks. It comes with the Resend plugin listed in the Claude plugin marketplace, and its name is `react-email`.